A coding agent that needs to create, read, update or delete Dataverse records, move data in bulk, or run advanced queries can be given those abilities with a single plugin. The same plugin extends to schema and metadata, administration, security, environment management, and the lifecycle of solutions, working by way of MCP, CLI, and SDK workflows. In the Claude plugin marketplace on claude.com, it appears under the name Microsoft Dataverse.